**The three `ANTHROPIC_CUSTOM_MODEL_OPTION` variables in Claude Code**

`ANTHROPIC_CUSTOM_MODEL_OPTION` and its `_NAME` and `_DESCRIPTION` companions together define one custom entry in the `/model` picker. This example makes a gateway-routed Opus deployment selectable:

```bash
export ANTHROPIC_CUSTOM_MODEL_OPTION="my-gateway/claude-opus-5-5"
export ANTHROPIC_CUSTOM_MODEL_OPTION_NAME="Opus via Gateway"
export ANTHROPIC_CUSTOM_MODEL_OPTION_DESCRIPTION="Custom deployment routed through the internal LLM gateway"
```

Claude Code reads environment variables at startup. Run the exports before you launch `claude`, or restart a session that is already open so that it picks them up.